**Q: I saw that Claude for M365 traces have fields about scripts and tool failures. Do those fields contain the Excel script Claude wrote?**

They don't. These diagnostic trace fields hold only fixed values, never the script or the error's text.

For an Office.js script that Claude asks to run in the Excel add-in's chat, the trace records whether the script's text contains `.charts`. This covers some scripts that the user then declines, so declining a script doesn't always keep that value off the trace.

For a failed tool call in any Claude for M365 add-in, the trace records two details where the error reports them: the Office API's error code, taken from a fixed list or given as `other`, and whether the error came from a chart object.